Much of a person's work sits in apps and not in local files: an inbox, a calendar, a team messaging tool, a CRM, cloud storage. Claude Cowork gives Claude access to those apps through connectors. Setup is a one-time step, and it does not need repeating for later tasks. To choose which connectors apply to a particular task, open the + menu in the message box and toggle them off or on.